**I'm writing detection rules and can't find the event name for Remote Control in Claude Code. I assumed every feature that moves data has its own event. What's it called?**

There isn't one. Remote Control has no dedicated OpenTelemetry event in Claude Code, so you have no event name to build that rule on.

It is still a path that can carry session content off a machine, alongside shell commands, MCP servers, hooks, plugins, WebFetch and tools that upload to claude.ai. Each of those other paths has events that record it, such as `tool_decision`, `mcp_server_connection` or `plugin_installed`. Remote Control is the exception.

What administrators do have is a control: the `disableRemoteControl` key in managed settings restricts Remote Control.